# Decision guide: adjust, disconnect, or remove a Claude connector

A connector links Claude to an outside service and gives it tools, the actions it can take in that service. Once added, every connector has a page of its own. Open your connectors list at claude.ai/customize/connectors/yours and select the connector to reach it. Three controls live there, each for a different goal.

**You want to keep the connector but control its tools.** Use **Tool permissions**. For a whole group of tools or for one tool, choose among **Always allow**, **Needs approval**, **Always ask**, and **Blocked**. If Claude should ask even in **Auto** mode, the option to select is **Always ask**. Some accounts don't have that option.

**You want Claude signed out of the service for now.** Use **Disconnect**, which appears on the page or in its three-dot menu. Claude signs out of the service, and the connector's page displays **Connect** for whenever you want to sign in again.

**You no longer want the connector on your account.** Open the three-dot menu and select **Remove**. That takes the connector off your account.

**You want the connector gone for your whole organization.** On Team and Enterprise plans this is an Owner's job, and it happens elsewhere: the Owner removes the connector from **Organization settings > Connectors**.

As a quick comparison, **Tool permissions** governs individual tools or groups of them, **Disconnect** ends the sign-in while leaving a page to reconnect from, and **Remove** takes the connector itself off the account.